**Questions and answers on subagents, effort and background sessions in Claude Code**

*Why did a subagent ignore `CLAUDE_CODE_SUBAGENT_MODEL`?*
Claude Code 2.1.251 (August 28, 2026) turned that environment variable from a blanket override into a default. A subagent, which is a worker inside the session, used the `model:` value in its agent definition or an explicit per-spawn model ahead of the variable.

*Was there a way to get the override back?*
Version 2.1.257 (September 1, 2026) added `CLAUDE_CODE_SUBAGENT_MODEL_FORCE`, which applied `CLAUDE_CODE_SUBAGENT_MODEL`, or the main model, to every subagent and ignored per-spawn and agent-definition overrides.

*Why did the effort level change after a model switch?*
From 2.1.251, `/effort` stored one default effort level per model. Switching to another model brought up that model's own saved level.

*Why did a Remote Control client show only a subagent's status?*
The live stream of tool calls and results added in 2.1.251 covered foreground subagents. Background subagents were the default, and Remote Control clients continued to see just their status.

*How does a user reach a background session that is still running?*
In 2.1.251 the message printed by `--resume` for such a session began spelling out the exact `claude attach <id>` command to run.

*Where were `attach` and its related commands listed?*
The same release added five entries to `claude --help`: `attach`, `logs`, `stop`, `respawn` and `rm`.